At home on his personal account, Kwame taught Claude his way of formatting lab summaries by uploading a ZIP file. At the materials company where he works, the option to add one isn't there.

He is trying to add a custom skill, a package that teaches Claude a specific workflow. On Claude Team and Enterprise plans, an organization owner can turn off skill creation for users. A missing create or upload option may mean the organization has User-created skills turned off. On Enterprise plans with custom roles there is a second possible cause: his role may not include the Create skills capability.

Kwame can still enable and use the skills that the owner has provisioned. If he needs to create his own, he should contact the organization owner.